**Why an organization owner may lack tenant-level access**

Someone who has just been made owner of an organization in Claude for Government gains no tenant-wide administrative access from that change. Ownership is a role held inside an organization, while tenant-level access comes from a different place, a membership list called tenant administrator. The two are assigned independently. A person can be on the tenant administrator list without owning any organization, and can own an organization without appearing on the list.